Farah's sandboxed deployment script talks to an internal service that demands a client certificate, and it stopped working once she let the proxy decrypt HTTPS traffic. In Anthropic Sandbox Runtime (srt), the fix is `network.tlsTerminate.excludeDomains`, a list of domain patterns in the same syntax as `allowedDomains`:

```json
{
  "network": {
    "allowedDomains": ["*.example.com", "internal-mtls.example.net"],
    "deniedDomains": [],
    "tlsTerminate": {
      "excludeDomains": ["internal-mtls.example.net"]
    }
  }
}
```

Matching hosts are tunnelled opaquely, so the client completes its own TLS handshake with the real upstream. They stay subject to the domain allowlist, but `filterRequest` and credential injection do not apply to their HTTPS traffic. The setting is meant for the two cases that the experimental TLS termination breaks: mTLS upstreams, where only the in-sandbox client holds the client certificate, and certificate-pinning clients that reject the MITM certificate.